`VERTEX_REGION_CLAUDE_5_6_OPUS` and `VERTEX_REGION_CLAUDE_5_6_SONNET` override the region for Claude Opus 5.6 and Claude Sonnet 5.6 when Claude Code uses Google Cloud's Agent Platform. Both were added in v2.1.354. Each has a fallback when left unset: `VERTEX_REGION_CLAUDE_5_5_OPUS` applies to Opus 5.6, and `VERTEX_REGION_CLAUDE_5_5_SONNET` applies to Sonnet 5.6. The fallback is skipped when the 5.5 value is global and you have set `CLOUD_ML_REGION`.